**`cache_control` on a `compaction` block: allowed? Where does the breakpoint land?**

It's allowed, and the breakpoint lands after the summary. On-demand compaction (beta header `compact-2026-09-04`) returns a signed `compaction` block that goes first in `messages`, replacing the turns it summarizes. That block works with prompt caching: set `cache_control` on it and the API places a cache breakpoint following the summary text.

Leave the block's `content` and `signature` untouched when you do this, since changing either returns a 400 error. If you estimate request size from `usage`, remember that with prompt caching `input_tokens` counts only tokens after the last breakpoint, so add `cache_read_input_tokens` and `cache_creation_input_tokens` as well.